**`must exec, not daemonize` on a session row**

A Claude Code background session can fail with its row in agent view reporting that the launcher `must exec, not daemonize`, with any output from the launcher after those words. The cause is a launcher that ran and then exited without replacing itself with Claude Code. A working launcher ends with `exec "$@"`. The launcher in question is the one named by the environment variable `CLAUDE_CODE_PROCESS_WRAPPER`, whose value has to be an absolute path to an executable that ends that way.